Engineering leaders, IT executives and technical decision-makers were among the respondents to a late-2025 survey on the adoption of AI agents. Some worked at startups and others at large enterprises, and their employers spanned multiple sectors. Anthropic and its research partner Material collected these responses, which supply the data for The 2026 State of AI Agents Report.